Claude Managed Agents is not offered on Amazon Bedrock's `bedrock-runtime` endpoint, the home of the `InvokeModel` and `Converse` APIs. Five Claude Platform API endpoints are missing there as well: Message Batches, Models, Admin, Compliance, and Usage and Cost. The Messages API is supported, so ordinary requests to Claude work even though these other parts of the platform are absent.